"Claude Rearview Roadmap Review: November 2026", an Anthropic webinar, listed several topics under "What you'll learn". Attendees were to hear which recent launches were ready to turn on, along with the admin settings that come with them. The list also covered what changed across Claude apps, enterprise controls and the Claude Platform, and where to find setup guides for everything the session covered.